Project instructions tell Claude how to behave in every conversation within a Claude project, a self-contained workspace in the Claude apps. They should be clear and specific about what is wanted, since vague instructions lead to inconsistent results. "Always include a call-to-action at the end of marketing copy" is an example of a specific requirement, and "Use a professional but conversational tone. Avoid jargon when possible" states a tone and style preference plainly.